An on-call engineer has a Java cron job that repeatedly checks whether his organization's external keys and external storage for Claude are healthy. He would rather be told when something breaks and when it comes back.

Webhook events, which are notifications delivered to an endpoint, fit that need, and the Anthropic Java SDK added the relevant ones in stages. Version 3.10.0 (2026-11-17) added webhook events for external key failure and recovery. Version 3.13.0 (2026-11-23) added webhook events for external storage failure and recovery. Handling both pairs takes 3.13.0 or later, and External Storage itself entered the Admin API as a beta in that release.

An earlier addition comes with the same upgrade. Version 3.7.0 (2026-11-09) added the `user_profile.program_status_updated` webhook event and accepted it on organization webhook endpoints.